# Maintenance checklist: the pull request review workflow in Claude Code GitHub Actions

The Claude Code GitHub Action (`claude-code-action`) runs Claude Code from workflow files in a repository. One of the workflows that the quick setup command `/install-github-app` can install has Claude review pull requests. Use this checklist when auditing it.

**Confirm that it was selected.** The review workflow is optional. Choosing **Set up GitHub Actions workflows** during setup presents two entries, the `@claude` mentions workflow and the pull request review workflow, and whoever ran setup could have deselected either. They could also have declined workflow setup altogether, leaving just the Claude GitHub App installed; in that case `/install-github-app` can be run again.

**Know where reviews appear.** Claude posts each review on the pull request itself. Not every pull request receives one: some are skipped, drafts among them, so a draft without a review does not show that the workflow is broken.

**Check the file's age.** A review workflow file made before v2.1.229 is brought up to date with two edits:

- Add `--comment` to the `prompt` line.
- Add the `claude_args` line from the review example in the Claude Code GitHub Actions documentation.

**Expect a different screen when rerunning setup.** In a repository that already contains a `claude.yml` workflow file, `/install-github-app` replaces the workflow list with an update prompt. To leave that file as it is, select **Skip workflow update (configure secrets only)**, and then skip the step of creating and merging a pull request.